**Added hosts and the setup component**

An added host in a Docker Compose install of a Claude Enterprise MCP tunnel uses the certificate authority (CA) of its first host, and it is the wrong place to run setup. Run there, setup can put a second CA on the tunnel and replace that host's certificate. Whether you rerun setup with a token or without one, do it on the first host only. For research preview tunnels, these instructions begin at release 3.0.0.